In the checklist that Anthropic's policy-starter skill (ai-governance-legal plugin, claude-for-legal repository) presents before drafting an AI usage policy, item 1 is Scope and item 2 is Permitted and prohibited uses. Scope defines the people bound by the policy (all staff, certain roles, contractors), the tools it reaches (GenAI only, all AI, specific vendors), and the data that is in or out of scope. Permitted and prohibited uses sets out three groups: the approved categories, the red lines, and the "ask first" cases.